**Q: In my Claude tool-use code I write out a fresh `messages` array for every request, copying in the earlier turns by hand. It worked for one tool call. Is that still the way to go once there are several?**

Switch to a single running list. Create `messages` once with the user's request, append to it as the agentic loop (the cycle of tool requests and tool results) proceeds, and pass that same list on every call. Each request then carries the complete prior context. In the Anthropic Python SDK:

```python
messages = [{"role": "user", "content": "Schedule a team standup on March 30, 2026 at 9am."}]

# Later, inside the loop, after running the tools:
messages.append({"role": "assistant", "content": response.content})
messages.append({"role": "user", "content": tool_results})
```

Here `tool_results` is the list of `tool_result` blocks your code built for that turn.